When a request to create a service account (a named workload identity) with `POST /v1/organizations/service_accounts` fails with HTTP 403, the response body is worth inspecting at `error.details.error_code`. Beyond the general HTTP errors shared by all Claude API methods, Create Service Account lists one error code of its own that is paired with status 403 and delivered in that field: `sandbox_egress_restricted`.